**What server-side fallback gives an app**

On Claude Platform, server-side fallback handles a refusal inside the API call that produced it. When a safety classifier declines a Messages API request, the API runs that request again on a different model before it responds. The user waits for a single round trip, and the app contains no retry logic of its own. The response identifies which model supplied the answer. The feature is in beta, so every request that uses it carries the `server-side-fallback-2026-07-01` beta.